Halfway through listening to an earlier explanation of a failing build, Oluwaseun gets yanked back to the bottom of the terminal. It happens again seconds later, while Claude is still working. He uses NVDA on Windows with Claude Code.

The cause is the terminal cursor. In screen reader mode, Claude Code's plain-text interface for screen readers, Claude Code moves the terminal cursor back to the prompt each time it writes new text. A screen reader that follows the terminal cursor jumps back with it.

The fix is on the screen reader's side: stop it from following the terminal cursor while reading. In NVDA, Oluwaseun presses `NVDA+6`, which stops the review cursor from following the terminal cursor, and he keeps his place as new output arrives. When he has finished reading, he presses `NVDA+6` again to turn following back on.